The Compliance API and Inference hooks share an audience: security, legal, and compliance teams at Claude Enterprise organizations. They differ on three points. On timing, hooks work inline before inference runs, and the Compliance API works afterward. On function, hooks allow or deny governed requests and covered files in real time, while the Compliance API retrieves records for audit and export. On direction, Anthropic calls the AI security server, an HTTPS service run by the organization or its vendor, for hooks, and the organization calls Anthropic for the Compliance API.